**Q: Some of my Claude Code rules and settings seem to be ignored or misapplied. Where do I look?**

Run `/status`. Claude Code 2.1.359 (January 5, 2027) added several warnings there:

- CLAUDE.md, a rule, a skill or an agent is saved as UTF-16. For CLAUDE.md and rules, this warning also appears at startup.
- A rule file loads for every file, or may not load, because its frontmatter has an unclosed quote or another broken line, or its `paths` have an unclosed bracket or brace.
- Managed `sandbox` settings don't count because another managed source comes first. `claude doctor` shows this warning too.

For the rule file warning, check the quotes, brackets and braces in the frontmatter first.